An operations manager at a design agency reads the Claude settings for each Slack channel through Terraform and sees only what was saved on the channel itself. She wants to know what is actually in effect there, and where each value was set.

The `anthropic_beta_claude_tag_slack_channels` data source of the Anthropic Terraform provider answers this through its optional Boolean argument `include_inherited`.

```hcl
data "anthropic_beta_claude_tag_slack_channels" "effective" {
  slack_workspace_id = "T0123ABCD"
  include_inherited  = true
}
```

When `include_inherited` is `true`, each channel's `settings` holds what applies in that channel once the settings levels above it are taken into account, and every member of `sources` names the level a value comes from. When it is `false` or left out, `settings` holds only what each channel itself stores, which is the view the manager had been seeing.